At 3 a.m. a channel is opened for a database outage at a streaming company, and Claude is added to it. Hana, the responder, is still getting to her laptop and dreads arriving to an empty room.

In Anthropic's claude-tag-oncall plugin, the `incident-init` skill acts the moment Claude lands in a new incident channel. It brings in the oncall memory, the shared notes that teams saved during setup, picks the matching team's section, and posts one short message.

When the channel was plainly opened for a live outage, as Hana's was, `incident-init` hands straight to the investigation without anyone asking. Responders arrive to a briefing rather than a blank channel: what broke, why, and a proposed fix. That fix waits for a person to confirm it, so the decision stays with Hana.